Claude Models on Google Cloud (Google managed) and Amazon Bedrock each have their own separation rule for offering Enterprise Frontier Safeguards (EFS) to end customers, who are your own customers. On Claude Models on Google Cloud (Google managed), serve them from a separate project. On Amazon Bedrock, serve them from a separate account. These replace the external organization used otherwise, and promptable and non-promptable offerings can share the project or account.